**I'm thinking about adding Long Session from the Claude marketplace. My understanding is that it all runs on my own machine and doesn't call out to the internet. Is that correct?**

Yes. The marketplace listing for Long Session describes the plugin as "Local Python, no network." It is written in Python, runs locally and does not use the network. That description applies to the plugin as a whole, which tells Claude to write a handoff once the context passes a token threshold, checks CLAUDE.md and skill files against size budgets, and adds a measured git and handoff board when a session starts.